**Q: Doesn't "study intervention" in the NIH/FDA protocol template from Anthropic's Clinical Trial Protocol skill mean only experimental drugs that haven't been approved yet?**

No, the term is broader on both counts. Section 6 of the template, "Study Intervention," says the intervention may be a drug (including a biological product), an imaging intervention, or a device subject to regulation under the Federal Food, Drug, and Cosmetic Act that is intended for administration to humans or use in humans. Approval status does not decide the matter: the template covers interventions that have been approved by the Food and Drug Administration (FDA) as well as those that have not yet been approved.